Google Cloud IAM is the system that controls access to Claude Managed Agents (beta) when you use Claude Models on Google Cloud (Anthropic managed). Two properties of this arrangement affect how you secure a deployment. An IAM role covers all the workspaces in its Google Cloud project, and taking Google Cloud access away leaves running sessions and scheduled deployments active.